A supplier has missed its third delivery, and the staff attorney at a furniture manufacturer wants to collect the facts and think through her leverage before writing a word of the notice. In the `litigation-legal` plugin of Anthropic's claude-for-legal repository, the first step of the demand-letter workflow does this:

```
/litigation-legal:demand-intake [title]
```

She replaces `[title]` with a title for the demand. The command runs an adaptive intake and writes `intake.md`, the file in the letter's `demand-letters/[slug]/` folder that holds context gathering, strategy, leverage and privilege filters. The letter itself comes from the second step, `/litigation-legal:demand-draft [slug]`. Like every output of the plugin, the intake file is a draft for attorney review rather than a legal conclusion.